**Worked example: an onboarding note for a new Claude Enterprise administrator**

Priya is handing over administration of her company's Claude Enterprise account, which is on the Enterprise Plan with usage-based billing. She drafts a short note on infrastructure for her successor and checks each line.

**Draft line 1: "Claude Enterprise runs on one cloud provider."** This is wrong. For commercial products such as Claude Enterprise and the Anthropic API, Anthropic uses multiple cloud service providers to process customer data. Priya rewrites the line and points to Anthropic's Subprocessor list, which documents those providers.

**Draft line 2: "We have no say in where traffic goes."** This is also wrong for her account. Selecting a traffic routing location, meaning the place to which customer traffic is sent, is available to Enterprise Plan users on usage-based billing. She keeps the billing condition in the note, because the option is stated for that group.

**Draft line 3: "Selecting a location settles where data lives."** Priya removes this claim and adds Anthropic's caveats: data is stored in the US, and it may also be processed for internal processes in countries where Anthropic or its affiliates operate.

**Draft line 4: "Recheck the locations by hand from time to time."** She replaces this with a subscription. The Trust Center News Feed sends proactive updates on where Anthropic or its Subprocessors operate.

The finished note reads:

> Anthropic processes customer data through multiple cloud service providers; see the Subprocessor list. Our Enterprise Plan is on usage-based billing, so we can select our traffic routing location. Data is stored in the US and may be processed for internal processes where Anthropic or its affiliates operate. Subscribe to the Trust Center News Feed for location updates.